**Design note: a spreadsheet assistant that builds files over several turns**

*Goal.* Users ask for a workbook, refine it across several messages, and download the result. The service calls the Claude API with the code execution tool, which runs Claude's code in a sandboxed container on Anthropic's infrastructure.

*State between turns.* Each conversation keeps one container. The service extracts `container.id` from a response and passes it to the requests that follow, so files written in turn one are still present in turn three. Reuse also maintains Python variables when programmatic tool calling is in use, which is the feature where Claude's script calls tools from inside the container.

*Tool version.* Some users want current figures looked up on the web, so requests also carry `web_search_20260318`. Because the service needs code execution for its own file processing, it declares a compatible version:

```json
{ "type": "code_execution_20260120", "name": "code_execution" }
```

Next to web tools dated `_20260209` or later, the code execution version has to be `code_execution_20260120` or later. The API rejects older versions in that combination.

*Status reporting.* The interface draws on two result blocks. A `bash_code_execution_tool_result` carries execution output, and its `return_code` tells the service whether the run succeeded or failed. A `text_editor_code_execution_tool_result` reports on file operations.

*Saving downloads.* The TypeScript backend always passes a downloaded file's name through `path.basename()` before writing to disk, which prevents path traversal attacks (names crafted to escape the intended folder). Every file goes to a dedicated output directory.